**Q: Those "From Claude, only you can see this" cards in Slack distract me. Can I switch them off for myself without taking them away from my teammates?**

Those cards are Claude Tag's private suggestions, offers that only one person in the channel can see, and you can pause yours. Open the **⋯** menu on a suggestion and select **Mute for a week**. The channel's Configure page opens and mutes suggestions for you for 7 days. The mute covers every channel of your organization, and other people still get their own suggestions. To end it early, go to any channel's Configure page and select **Unmute** in the "Suggestions muted for you" bar.